**Q: I skipped User Profiles in `ant` because I thought the feature wasn't generally available. Has that changed?**

It changed on 2026-10-19, when Anthropic CLI (`ant`) 1.43.0 made User Profiles generally available. Two more additions followed within a week:

- **2.1.0 (2026-10-21)** added enforcement status, actions and a filter to user profiles.
- **2.4.0 (2026-10-26)** added `user_profile_id` to External Keys and Workspaces.

Version 1.43.0 is the minimum for generally available User Profiles. Enforcement status and actions need 2.1.0, and the `user_profile_id` field on External Keys and Workspaces needs 2.4.0.